On Claude Code versions older than v2.1.283, two conditions had to hold before the VS Code extension took a conversation's starting permission mode from managed settings or `~/.claude/settings.json`. The plan had to be Pro, Max, Ultra, or Team, and the session had to fetch feature flags. The key subject to these limits was `permissions.defaultMode`. If either condition failed, the extension on those versions didn't apply that key when picking the mode for a new conversation.